Timestamp interpolation means that code inserts the current time into a prompt string. When this is done in the header of a system prompt, Claude API prompt caching fails for everything after the timestamp, and a `cache_control` marker further along does not change that:

```json
"system": [
  {"type": "text", "text": "Time: <current timestamp>. <large shared prompt>", "cache_control": {"type": "ephemeral"}}
]
```

The marked block differs on each request, so its prefix never matches. Stable content has to come physically before volatile content in the rendered prompt.